The README for `privacy-legal`, the Privacy Counsel Plugin in Anthropic's Claude for Legal repository, states: "Every output is a draft for attorney review — cited, flagged, and gated — not a legal conclusion." It divides the work between software and attorney. The plugin reads the documents, applies the team's playbook, finds the issues and drafts the memo. A lawyer then reviews, verifies and decides.